**Is `--load-concurrency` enough to trigger a load test in the MCP Inspector CLI?**

I thought passing `--load-concurrency 20` would imply load mode. Do I need anything else?

You do. The `--load` flag is what tells the MCP Inspector to load-test a tool instead of calling it once, and every `--load-*` flag requires it. `--load` has requirements of its own: it needs `--method tools/call` together with `--tool-name <name>`, or a scenario in place of the tool name. A working command looks like this:

```bash
mcp-inspector --cli <server> --method tools/call --tool-name search \
  --tool-arg query=mcp --load --load-concurrency 20 --load-duration 30
```